An aquarium-monitoring app has a tool that produces a tank snapshot and a caption. The developer has been flattening everything into one string, assuming that a tool can return only text to Claude.

In the Claude API, the `content` of a `tool_result` block (a tool's reported outcome) may be a string or a list of `text`, `image`, `document` or `search_result` blocks:

```json
"content": [
  { "type": "text", "text": "Tank 2, morning" },
  { "type": "image", "source": { "type": "base64", "media_type": "image/jpeg", "data": "/9j/4AAQSkZJRg..." } }
]
```

A water-test log could travel as `{ "type": "document", "source": { "type": "text", "media_type": "text/plain", "data": "15 degrees" } }`.

Member tools of the computer use and browser use toolsets are the exception. Their results allow only `text` and `image` blocks, and a browser use result may add one `browser_state` block.